**Whose quota does a plugin read burn when I pass `organization_id`? And does plugin traffic eat into our other Admin API limits?**

A Plugins API read that passes `organization_id` is charged to the organization in which the key was created. If the key has no organization of its own, the read counts against the parent organization's limit.

As for the second question, it doesn't: the Plugins API limits for a Claude Enterprise organization are separate from that organization's other Admin API limits. Within the Plugins API, though, the count is shared across all of the organization's keys. An inventory job on one key and an audit script on another draw from the same 300 reads per minute, and all writes share the same 60 per minute.